Diligence, the last of the 4Ds in Claude Academy's AI Fluency for Students course, has two requirements when a student learns with AI. The first is following academic policies. The second is keeping the ability to explain, apply and stand behind everything the student submits. That second requirement holds even for work where AI helped.